**Caching and persistence in `SummaryIndexedVectorDB`**

`SummaryIndexedVectorDB`, the summary-indexed vector database in the Claude Cookbook retrieval augmented generation (RAG) guide of July 2, 2024, keeps a `query_cache` that makes repeated queries more efficient. The Python class also persists itself to disk as a pickle file, so later sessions can load it quickly. The path includes the name given to the database:

```python
self.query_cache = {}
self.db_path = f"./data/{name}/summary_indexed_vector_db.pkl"
```